If a developer's Claude organization pays for API usage through a cloud marketplace, one way of charging customers is closed to it: having them cover the product's Claude usage from their own Claude organizations. That arrangement, the beta feature called Linked billing, is available only when Anthropic bills the developer's organization directly, whether by invoice or through credits bought in advance.